Someone who belonged to an RBAC group for only part of a UTC day still matches that group for the day when project analytics are filtered, because membership is attributed at time of usage. The group can be named by a bare UUID or by the `rbac_group_...` tagged id that responses and the spend-limits API emit. Users are named by `user_...` ids and projects by `chan_...` ids. These are the values for `rbac_group_id`, `user_id` and `project_id` in `filter[]` on the beta Claude API endpoint Get Project Usage (Claude Enterprise, `read:analytics`).

```
GET /v1/organizations/analytics/projects?filter[]=rbac_group_id:{id}
```